**Our bootstrap server hands out Claude Desktop settings. How do I define the Salesforce MCP server there?**

Put this entry in the `managedMcpServers` key of your bootstrap response. With MDM, it goes under the same key in the managed configuration.

```json
{
  "name": "salesforce",
  "transport": "http",
  "url": "https://api.salesforce.com/platform/mcp/v1/platform/headless",
  "oauth": {
    "clientId": "YOUR_CONSUMER_KEY",
    "authorizationServer": ["https://login.salesforce.com"],
    "callbackHost": "localhost"
  }
}
```

Replace `YOUR_CONSUMER_KEY` with the Consumer Key of the agent registered for Claude Desktop in Salesforce's Headless Toolkit App. Don't change `name`, because Claude Desktop uses it to match the entry to the server that the Salesforce plugin defines. `authorizationServer` holds exactly one URL. A sandbox org needs a different `url` and the sandbox's login URL.